**Where a new review rule for the C# SDK goes**

A maintainer who wants to add a review rule for hand-written code in the official Anthropic SDK for C# has one place to put it: under the heading "This repository's own rules". Everything outside that heading is produced by a generator, so an edit there has to be made in the generator instead. The document in question tells reviewers what to raise as Important, together with functional bugs, and what to leave unreported. It is `REVIEW.md` in anthropics/anthropic-sdk-csharp on GitHub.